Getting from the fictional data of the Claude for commerce examples to an agent wired to your own systems does not have to be manual work. After you clone github.com/anthropics/commerce-agents, a tool included with this open-source blueprint for shopping and merchant agents can consult the cloned code as its reference and build the same design for your business. That tool is the blueprint's Claude Code plugin.